**Q: Okay, I ran `npm run dev` on the Claude Agent SDK Simple Chat App and things seem to have started. There are two addresses, though. Which one do I actually visit to chat?**

Open http://localhost:5173 in your browser. That address serves the frontend of the Simple Chat App demo, which is built with Vite + React, and it is where you use the app.

The other address, http://localhost:3001, is the Express + WebSocket backend. Both parts are started by the same `npm run dev` command, which is why you have two addresses. For chatting, port 5173 is the one to use.